`order_by` sets the sort key for the Compliance API's List remote sessions endpoint, `GET /v1/compliance/apps/sessions/remote`. Its default, `created_at`, lists the newest sessions first. The other value, `updated_at`, lists the least recently active first and carries conditions: every page needs `updated_at.gte` or `updated_at.gt`, that time must fall within the last 30 days on the first page, and no other filter is allowed except `organization_ids[]`.

```http
GET /v1/compliance/apps/sessions/remote?order_by=updated_at&updated_at.gte=<RFC 3339 time>
```